Two keys in the same Claude Console organization can differ in ability because of when each was made. Suppose an admin creates one just to manage workspaces, at a time when the Safety Cases API is available to the organization. That Console Admin API key can also read and respond to the organization's Safety Cases, and the admin can't exclude this. Keeping the set of people who create and hold these keys small is the recommended precaution.